Working on Linux, Priya named her plugin's files freely: `notes: draft.md`, `con.md` for a contracts helper, and both `Guide.md` and `guide.md`. The Claude plugin directory's developer portal gives her no findings at all, only the error **Couldn’t validate that repository**.

File and folder names in a submission must be valid on both Windows and macOS. That rules out:

- a colon in a name
- a trailing dot or trailing space
- a Windows device name such as `con.md` or `prn`
- two names that differ only by capitalization

Breaking any of these stops validation before a report exists. Priya renames the files to `notes-draft.md` and `contracts.md`, merges the two guides, pushes, and validates again. If the error remains, she should check the plugin path and her `.gitattributes` files, which produce the same message.